If an application already appends `role: "system"` messages partway through a Claude Messages API conversation, its model and platform also support making such a message last one turn, because availability is the same for both. That covers platforms such as the Claude API, Microsoft Foundry and Amazon Bedrock, where the bedrock-runtime route works through InvokeModel only and not through Converse. The one-turn variant, known as a turn-scoped system message, is in beta, so it has an additional requirement: requests that use it must send the beta header `mid-conversation-system-clear-at-2026-08-21`.